Anthropic's Go SDK and its `ant` CLI are both Go modules, and both received a new module path at version 2.0.0, their first release on Claude API version `2026-10-21`.

```text
github.com/anthropics/anthropic-sdk-go/v2
github.com/anthropics/anthropic-cli/v2
```

The first line is the SDK and the second is the CLI. The shared suffix follows a rule of Go itself: once a module reaches major version 2 or later, its path has to end in that version.